**Q: We're aiming for the entry level of Anthropic's agent Zero Trust framework. I assumed short-lived tokens and the like were stretch goals for later tiers. True?**

That assumption is mistaken. Anthropic's guide "Zero Trust for AI Agents" has three tiers, and Foundation is the one where organizations start. The guide says the Foundation floor has been raised in response to AI-accelerated offense. Four controls are now "entry requirements, not aspirations":

- short-lived tokens
- cryptographically rooted identity
- identity-based isolation
- automated first-pass triage

A team planning for Foundation should count all four as part of its starting scope, since the guide places them at the point of entry to the framework.